**Q: I'm new to this and mostly care about my own site's numbers rather than competitors. Which OpenRush tools should I look for once it's added to Claude?**

Three names in the OpenRush tool list point to search, website and ad figures: `get_search_performance`, `get_website_analytics` and `get_ad_performance`. The list also includes `list_connections` and `list_websites`. OpenRush's Claude marketplace listing presents these five by name among its 24 tools and does not describe them individually. Separately, the listing says that Claude connected to OpenRush can read your Google Search Console, Google Analytics and Google Ads for real clicks, sources, positions, spend and conversions, which is the data about your own site and campaigns.